**I'm writing a typed wrapper. What shape comes back after I add a member to a Workspace?**

The Claude API's beta Create Workspace Member endpoint returns a `BetaWorkspaceMember` object, which describes a user's membership in a Workspace. It has four fields:

- `type` is the object type, and for Workspace Members it is always `"workspace_member"`.
- `user_id` is a string.
- `workspace_id` is a string.
- `workspace_role` is the member's role, typed as `BetaWorkspaceRole`.

Because `type` never varies for this object, your wrapper can model it as a literal constant. The role field is an enumeration of five strings: `"workspace_admin"`, `"workspace_billing"`, `"workspace_developer"`, `"workspace_restricted_developer"` and `"workspace_user"`.